Assistant tools, document review and intelligent workflows for lawyers all run on Claude at one European legal technology company, according to a customer story that Anthropic published. Flexible agentic workflows, meaning workflows in which AI agents do the work, are offered across the whole of that company's legal platform. The company is Legora, whose users are law firms and in-house legal teams.